`values.yaml` is the file, and `mcp-tunnel` the name, that Helm commands use in the leak response for a Claude Enterprise MCP tunnel. Docker Compose commands run in the install's deployment directory. Argo CD or `kubectl apply` users, Kustomize included, follow the Helm instructions wherever their tool has none of its own. An install with another install name puts that name in place of `mcp-tunnel` in each of its steps and commands, on linked pages too. All of these rules hold unless a step says otherwise.